**I figured the intake templates in Claude for Law School Clinics were just unordered checklists of topics that students work through however they like. Am I wrong?**

Yes, they contain more than a list of topics. Each practice-area intake template in the plugin holds the questions to ask, arranged in the order to ask them, together with notes on sensitive handling. Criminal history in an immigration intake is one example: the interviewer should explain why the question is being asked. The same format applies to every template used by the `/client-intake` skill, including `immigration.md`, `housing.md`, `family.md` and `consumer.md`.